**Our OpenAI Agents SDK app rejects expense messages with no dollar amount using `@input_guardrail`, and checks the answer with `@output_guardrail`. How do those checks carry over to the Claude Agent SDK in Python?**

Both become plain functions. The input check is called before the agent loop starts, and a `UserPromptSubmit` hook is the alternative for that case. The output check is applied to `ResultMessage.result`, the agent's final answer, after the loop finishes.

Your input logic can stay almost unchanged:

```python
import re

def has_dollar_amount(user_input: str) -> bool:
    return bool(re.search(r"\$\d+", user_input))
```

With plain functions, the guardrail logic lives in application code and is called in your run function. It isn't registered on a framework object, as it was with `Agent(input_guardrails=[...])`.